**What does `summarize_document()` need from me?**

*Translating Anthropic's legal summarization helper to C#. What are its inputs, and what's it called outside Python?*

The function in Anthropic's legal summarization guide has two required inputs: the document's text as a string and a list of details to extract. Its Python signature is:

```python
def summarize_document(
    text, details_to_extract, model="claude-opus-5-6", max_tokens=16000
):
```

Inside, it assembles a prompt for Claude out of three pieces: the details to extract, the instructions for summarizing, and the document itself. In C# the name is `SummarizeDocument()`. TypeScript, Go and Java use `summarizeDocument()`, and PHP uses `$summarizeDocument()`. The C# version is called with variables named `documentText` and `detailsToExtract`, which match `document_text` and `details_to_extract` in Python.